An account executive selling medical equipment has a renewal meeting tomorrow with a customer she inherited from a colleague. She does not know what was discussed before, and she suspects that some follow-ups were dropped. Sybill's listing in the Claude marketplace names four uses for the Sybill plugin with Claude, and two of them match her problem. One is preparing for meetings with full conversation history, which covers the earlier talks she missed. Another is surfacing action items from calls, meaning the tasks that came out of those conversations. The remaining two uses suit her manager's questions: identifying at-risk deals and spotting patterns across a team's interactions. All four are uses that Sybill's listing claims for the product. To try them, she connects Sybill to Claude with the listing's "Add to Claude" link and asks about the customer's past calls.